Managed Agents is the name to look for when deploying prebuilt self-hosted workers, the processes that poll a work queue and run session tool calls on hosts you operate. This API has beta status on both of its platforms, the Claude API and Claude Platform on AWS. Using it for such a deployment requires a beta header, and the value to send is `managed-agents-2026-04-01`.